"I'm looking at the meeting on my screen right now," says Dele, a support engineer at an events company, "so why does our code insist it doesn't exist?"

His symptom appears in the REST API runbook of the partner-built Zoom plugin, kept in Anthropic's knowledge-work-plugins repository. According to the runbook, when a resource exists in the Zoom UI but the API returns not found, an ID type or encoding mismatch is a top cause.

Type is the first thing for Dele to check. Zoom has a numeric Meeting ID, used for many standard meeting operations, and a Meeting UUID, used for some past-instance, recording and report operations. He may be sending one where the endpoint expects the other. Encoding comes second: a UUID containing `/` or `+` needs careful URL encoding, doubled where needed.